Three separate layers can refuse a sampling parameter on its way to Claude. The first is the client: the `anthropic` Python SDK 1.x removed `temperature`, `top_p` and `top_k` from its method signatures. The second is the model, which matters while requests carry API version `2023-06-01`, where the parameters still exist and some models accept them. The third is the API version itself. Once requests carry `2026-10-21`, the Claude API rejects all three whichever model is named.